Generated brand voice guidelines need a consistent shape, with content drawn from discovered and analyzed material and no blank headings left standing where data was missing. Tribe AI's Brand Voice plugin for Claude Cowork handles this with a copy-and-fill markdown structure whose instruction reads: "Omit sections with no data rather than including empty placeholders." That structure is the Brand Guidelines Output Template, stored as guideline-template.md among the references of the plugin's guideline-generation skill in Anthropic's knowledge-work-plugins GitHub repository.